**`get_prompt` in a Python MCP client**

`get_prompt` is the async method a Python Model Context Protocol (MCP) client uses to retrieve one specific prompt from the server. It accepts the prompt's name and an `args` dictionary typed `dict[str, str]`, forwards both to the session's `get_prompt` call, and returns the `messages` field of the result.

```python
async def get_prompt(self, prompt_name, args: dict[str, str]):
    result = await self.session().get_prompt(prompt_name, args)
    return result.messages
```

Both the keys and the values in `args` are strings.